**`tool-results/`, `mcp-tasks/`, and `connector-downloads/` in Claude Code**

`tool-results/`, under `~/.claude/projects/<project>/<session>/`, contains large tool outputs spilled to separate files, your messages that were too long to send in full, and full-size copies of images returned by MCP (Model Context Protocol) tools. Its sibling `mcp-tasks/` stores what a resumed session needs to follow its running MCP tasks again, plus finished results Claude hasn't read. `projects/<project>.<hash>/connector-downloads/` holds files Claude saved from a connector. Claude Code deletes all three once they are older than the `cleanupPeriodDays` setting.